**Timeline of a sweep against a command-line eval**

This sequence follows the eval-audit-and-sweep skill for Claude Code, from the "Picking the Right Model" workshop at Code with Claude. Each model-and-settings combination in the sweep is called a cell.

**First, scope.** Claude confirms which models the user can access and how many trials to average. The three families stay in by default, a family is removed only for lack of API access, and the user is not asked to prune the grid. With one model left, Claude warns before launch that there will be no cross-model comparison, only a ranking of settings within that model.

**Second, the patch.** If the CLI offers only `--model`, a grep for `litellm`, `anthropic`, `client.messages` or `completion(` finds the LLM call. A few added lines merge thinking and effort values from environment variables into its kwargs, on the agent-side call only, so judge and user-simulator calls do not change. Env vars avoid argparser changes.

**Third, the runner.** For a CLI, the wrapper usually becomes a subprocess launcher that sets those variables per cell. An existing `--save-to` or `--output-dir` flag is worth checking for before diffing a results directory. Tokens and cost are read from the harness's own results file instead of being re-derived from price tables. The runner takes a trial identifier and writes one `sweep_results_<trial>.json` per trial.

**After a crash.** Re-invoking the runner is safe. A cell is skipped only when its results file contains the expected number of examples, so finished cells are not paid for twice and half-finished ones are not accepted.

**Last, the plots.** A separate plotter script globs the JSON files, averages across trials and draws. Plot iterations cost nothing, and a model added or swapped later reruns only the missing cells.